**`--tool` on `ant beta:agents create`**

`--tool` adds a tool to the agent that `ant beta:agents create` creates through the Claude API (agents are in beta). The flag is repeatable: every occurrence appends one element to an array, and `--event` behaves the same way.

```bash
ant beta:agents create \
  --name "Research Agent" \
  --model '{id: claude-opus-5-6}' \
  --tool '{type: agent_toolset_20260401}' \
  --tool '{type: custom, name: search_docs, description: Search the documentation, input_schema: {type: object, properties: {query: {type: string}}}}'
```

The resulting array has two elements, the toolset and a custom tool called `search_docs`.